A version suffix, `/v2`, ends the module path that Go developers use for Claude Platform, and it appears twice: once in `go get` and once in the import block. In the request, plain text is wrapped in two layers, first as a text block and then as a user message. After the call to Claude Opus 5.6, `err` is tested before the content is printed. The module that works this way is the Anthropic Go SDK.

```bash
go get github.com/anthropics/anthropic-sdk-go/v2
```

```go
package main

import (
	"context"
	"fmt"
	"log"

	"github.com/anthropics/anthropic-sdk-go/v2"
)

func main() {
	client := anthropic.NewClient()
	params := anthropic.MessageNewParams{
		Model:     anthropic.ModelClaudeOpus5_6,
		MaxTokens: 1024,
		Messages: []anthropic.MessageParam{
			anthropic.NewUserMessage(anthropic.NewTextBlock("Hello, Claude")),
		},
	}
	message, err := client.Messages.New(context.TODO(), params)
	if err != nil {
		log.Fatal(err)
	}
	fmt.Println(message.Content)
}
```